**Q: Two things about Claude Code. It compacted a long conversation while I was away from my desk, which I didn't want. Also, can I decide where plan files get saved?**

For the first, look at `idleCompaction`. That setting can stop Claude Code from compacting a long conversation that you've stepped away from. For the second, use `plansDirectory`, which chooses where plan mode writes its plan files.

Neither key is limited to a particular file. You can put them in the user settings at `~/.claude/settings.json`, the project settings at `.claude/settings.json`, or the local settings at `.claude/settings.local.json`, and an organization can include them in the managed settings that it deploys.